A message during Claude sign-up saying that a phone number was used too many times, or is already in use, has a specific cause: three other Claude accounts were previously verified with it. A fourth account cannot be verified while those three are linked, because Claude's phone verification caps each number at three accounts.